The `EnvironmentWorker` setting `max_concurrent_calls` (TypeScript: `maxConcurrentCalls`; Go: `MaxConcurrentCalls`) starts at 1, so a self-hosted Claude Managed Agents (beta) session runs one tool call at a time. Remove the cap with `None` (TypeScript: `null`; Go: `-1`). Above 1, calls from separate session threads overlap, and your tools must be safe to call concurrently. A single thread's calls remain sequential, with one exception: in a session with async tools, only calls to the same built-in tool take turns, and `write` and `edit` count as a single tool.